**When does the colorizing skill in the Colorize Photos plugin apply, and do I actually get a file back?**

Yes, you get a file: the description of the `colorize-photos` skill says it delivers the result as a finished file. That skill is part of Colorize Photos, a Claude marketplace plugin for black and white photos from a MegaScenes library. As for when it applies, the description says to use it whenever a person asks for a colorized photo. It also gives sample requests of the same kind: "colorize old photos," "colorize black and white photos" and "photo colorizer." Those phrases are offered as examples, introduced with the words "things like," and the general condition is a request for a colorized photo.